After each phone call, an auto repair shop's assistant writes a recap for the mechanic. The request still lists the parts-ordering function, and the developer wants certainty that nothing gets ordered during this step. So far the only safeguard is a prompt line saying "please don't order anything."

The Claude Messages API has a direct setting for this. The `tool_choice` parameter controls whether Claude calls tools, and its `none` option means Claude can't call them:

```python
tool_choice={"type": "none"}
```

This Python argument has to be set explicitly here because of how the defaults work. A request that provides tools defaults to `auto`, in which Claude determines whether to call one. `none` is the default only for a request that provides no tools. One cost applies if the shop uses prompt caching: changing `tool_choice` between requests invalidates the cached messages.